**Manual sync in an Argo CD change to an MCP tunnel**

A manual sync is the step that deploys a change to a Claude Enterprise MCP tunnel managed by Argo CD. It comes after you edit the values in the Argo CD Application and before you watch the rollout. The watching takes two commands, run in this order:

```bash
kubectl -n mcp-tunnel rollout status deployment/mcp-tunnel
kubectl -n mcp-tunnel get pods -l app.kubernetes.io/component=gateway
```

If the install was given a name other than `mcp-tunnel`, put that name in both commands.